**Is the nested model call budget on a Claude Code self-hosted runner a spending cap?**

*I set `--nested-model-call-budget 50` to limit what nested calls cost. Am I protected?*

Not on spend: the limit counts calls and doesn't cap what they cost. `--nested-model-call-budget <n>` (environment variable `SELF_HOSTED_RUNNER_NESTED_MODEL_CALL_BUDGET`, default `200`) is the maximum number of model calls per session through `--nested-model-access`, the option in Claude Code v2.1.327 or later that lets commands in a session run `claude -p` as the session's owner. Those calls can bill usage credits without asking.

The count also starts over in two cases: when the runner restarts, and when the session moves to another runner. Self-hosted environments, where runners execute Claude Code cloud sessions on your hosts, are in public beta on Team and Enterprise plans.